Confirmation that a Claude Tag Bundle Domain is gone arrives as an HTTP 200 response with a short JSON body:

```json
{
  "bundle_domain_id": "bundle_domain_id",
  "type": "bundle_domain_deleted"
}
```

A `type` of `"bundle_domain_deleted"` marks the deletion, and the `bundle_domain_id` string reports which identifier the Bundle Domain had. In the beta Claude API, this response to the Delete Bundle Domain method is a `BetaClaudeTagDeletedBundleDomain` object.